A developer who wants one agent to direct domain-specific subagents, combine findings from several sources and hand an executive a summary with recommendations to act on can find a worked example in the Claude Cookbook. The example is written in Python with the Claude Agent SDK and brings in hooks, output styles and plan mode alongside the subagents. It appeared on September 12, 2025 under the title "The chief of staff agent".